The seo-ai-visibility audit checklist in Anthropic's Small Business plugin scores every finding on two axes, impact and effort, and ranks by impact first. Impact has three levels. High means the problem blocks discovery entirely or states something false about the business. Medium means it reduces how well a page performs or how accurately the page is understood. Low means fixing it is a real improvement with no urgency.